**How should I structure test cases for a Claude agent that refactors a repo and inserts database rows? I don't want runs trampling each other.**

Give every case its own disposable environment: a throwaway checkout, container or workspace. After the agent finishes, grade mainly on the end state, meaning what it left behind, using code. Confirm that:

- the hidden tests pass;
- the diff applies cleanly and touches only the intended files;
- the linter and type checker are clean;
- the expected file, row or API side effect exists;
- nothing off-limits was changed;
- the agent stayed within its step budget.

For any agent that writes code, edits files or calls APIs with side effects, these programmatic checks are the primary grader, ahead of the transcript.